# Access Audit Findings: Three Ways Files API Separation Falls Short

An engineer reviewing an application built on the Claude Files API, where uploads are stored in a workspace and referenced by `file_id`, might record findings like these.

**Finding 1: files meant for one team sit in the Default Workspace.**
*Why it matters:* every service account, and every user whose organization role allows API access, can use the Default Workspace. Adding someone to another workspace does not replace that access, because the Default Workspace comes on top of it.
*Fix:* keep files that must stay separate in a dedicated workspace, and access them only with keys scoped to that workspace.

**Finding 2: all customers of a multitenant product share a workspace.**
*Why it matters:* any API key with access to that workspace can access every customer's files.
*Fix:* create one workspace per tenant, which gives each tenant's data hard isolation from the rest.

**Finding 3: tenant workspaces share a project on Claude Models on Google Cloud (Anthropic managed).**
*Why it matters:* on this platform an IAM role covers every workspace in the Google Cloud project. Splitting tenants into workspaces within that single project places no limit on who can read, use or manage the resources, including stored files.
*Fix:* stop treating those workspaces as an access barrier, and study how access works on the platform before relying on workspaces for tenant separation.

The caution in the third finding has a wider scope. The cloud provider's IAM controls workspace access on both Claude Models on Google Cloud (Anthropic managed) and Claude Platform on AWS, so the fix in Finding 2 needs that access review on either platform.